**Q: Does the Modal connector only let Claude read stuff, or can it actually run things?**

It does more than read. Through the Modal connector from the Claude marketplace, Claude can take real actions in your Modal workspace. It can run code on both GPUs and CPUs, deploy apps and update ones already deployed, start Sandboxes, and build images. It can also move files in both directions, into Volumes and back out of them. So if you ask Claude to run a script on a GPU and then copy the output files out of a Volume, both steps fall within what the connector allows, inside the workspace and environments you authorized at sign-in.